Keycloak is an open-source identity and access management server that can run as an authorization server. In that role it can accept the workload authorization grants that a self-hosted Claude Managed Agents deployment signs. Keycloak does not check three things in such a grant: `typ`, `agent_id`, and `resource`. The realm setup for Managed Agents compensates for each of those missing checks, so an administrator must carry out every setup step and skip none.